Session retention in Claude Desktop, which applies a retention period to Code sessions, changed for third-party (3P) deployments in v18.19841.1 (2026-12-01). From that release, when the app can't clean up a Code session's conversation history, it keeps the session beyond its retention period. It then tries again about a day later, or sooner if the app restarts before then.